Anything wrapping a cloud API should, by default, be built as a hosted service speaking the Model Context Protocol (MCP) over streamable HTTP. The exception is a server that must touch the user's local machine. Claude is instructed to take a firm position here and name a single deployment path. This default, the remote streamable-HTTP MCP server, heads the ranked options in Phase 2 of `build-mcp-server`, the entry skill of Anthropic's mcp-server-dev plugin.